Picture a coding assistant on the Claude API whose user asks for a variable rename, then for a diagnosis of a tricky bug. Only the second turn warrants heavy work from the model. The application wants to spend more tokens there without breaking the prompt cache that holds the conversation so far. The form of the effort setting that allows this is per-message effort: it varies the level between user turns and keeps the cached prefix, so higher effort goes only to the turns that need it.